**Which keys verify a deployment's signature**

To confirm that a self-hosted Claude Managed Agents deployment really signed a workload authorization grant (the JWT it exchanges for an access token), the authorization server looks at the `iss` claim and uses the keys it trusts for that issuer. The signature also has to use one of four algorithms: `ES256`, `ES384`, `ES512`, or `RS256`. Trust is set up in advance, when the administrator asks the operator for two things. One is the deployment's issuer URL, and the other is the key set found at its `jwks_uri`.